Re-running last week's export gave a nonprofit's data engineer different numbers. The web search totals she pulled on November 19, 2026 for the two days before no longer match a fresh pull, while totals for early November are unchanged.

A correction in the Claude Enterprise Analytics API explains it. On November 23, 2026, a fix went live for an undercount in the List User Activity endpoint. Its top-level `web_search_count` had not counted every search tool that Claude uses in chats, so some searches were missing. The field now includes them and can be higher. Most of the added searches come from Chat and Cowork unified.

The fix applied to data for November 17, 2026 (UTC) and later, so counts already pulled for those days can change, and she should refresh them. Earlier days were not recounted, so a trend line across November 17 mixes two ways of counting.